Fatima leads a platform team and is writing permission rules and hook matchers for Claude Code. She wants them to cover the checklist that Claude keeps during multi-step work, but she doesn't know which names to use, and a teammate's session shows a different name than hers.

Claude Code calls these the task-tracking tools, and they come in two forms. The first is the set of four Task tools: `TaskCreate`, `TaskGet`, `TaskUpdate`, and `TaskList`. The second is `TodoWrite`, which replaces the Task tools when `CLAUDE_CODE_ENABLE_TASKS=0` is set. A teammate who sees `TodoWrite` has that variable set to `0`.

Tool names are the exact strings used in permission rules, subagent tool lists, and hook matchers, so to cover both setups Fatima's rules need all five names.